**Night audit by mouse and keyboard**

A hotel group's reservation software offers only a desktop window, so an agent operates the screen each night to reconcile bookings. It runs on Amazon Bedrock with Claude Sonnet 5.5 and the computer use tool `computer_20251124`. The developer hopes that upgrading to Claude Sonnet 5.6 means changing only the model.

It takes more than that. Claude Sonnet 5.5 accepts `computer_20251124` on Amazon Bedrock, but Claude Sonnet 5.6 returns a 400 error for it. Computer use on Claude Sonnet 5.6 requires the `computer_toolset_20260801` toolset.

The migration has two parts: replace the old tool with `computer_toolset_20260801`, and update the agent loop to work with the toolset. Since this fix changes the request's tools, it belongs in new conversations. Changing tools ahead of a returned thinking block gets a 400 error by default on Claude Sonnet 5.6.